A medical writer has just read a comparison of two preclinical studies that Claude built from Benchling data. The content checks out, but a summary in a chat is not the polished report she needs for a regulatory submission, and she is about to start retyping it into a blank document.

A follow-up prompt in the same conversation gets her there. After reviewing the study comparison, she can ask Claude to create the report:

```
From these results, generate a Study Report that I can include in my regulatory submission.
```

The order matters: she reviews the comparison first, then requests the report. The words "these results" point Claude to the comparison it already produced through the Benchling connector, the link to her Benchling workspace that is set up under Customize → Connectors.